**Q: I'm building an MCP server SDK with webhook events. What state do I need for the cursor in each payload? Does it require a database?**

In-memory state is what the design describes. In SEP-3415, the MCP Events Extension (created 2026-10-05, Final), the payload `cursor` is a watermark: everything at or before it has been acknowledged or abandoned. The server computes it from its retry queue, holding the upstream position and acknowledgement status of in-flight events for each active subscription.

With that bookkeeping, the server leaves `cursor_N` out of event N's payload until the events at positions before N have been acknowledged or given up on. The state is scoped to the subscription's TTL (its negotiated lifetime), is lost on restart, and is rebuilt when the client refreshes. It's still per-subscription logic that a server SDK has to implement.